Committing a choice of instruction files to a repository's project settings won't work in Claude Code, and local settings are ignored for this too. Three places are read: `~/.claude/settings.json`, a file passed with `--settings`, and managed settings. In any of them, the **Project instructions** value is written as the `instructionFiles` option of the built-in `AGENTS.md` plugin, inside `pluginConfigs`:

```json
{"pluginConfigs": {"cc-plugin-agents-md@builtin": {"options": {"instructionFiles": "claude-md-and-agents-md"}}}}
```

The ID shown is recognized from v2.1.285; versions before that need `agents-md@builtin`.